A founder is rehearsing her pitch with Claude the night before an investor meeting. She wants short, tough pushback on her numbers, yet she has only pasted the deck and asked, "Thoughts?" Nothing in that message says what sort of partner she is looking for.

The AI Fluency Framework, taught on Claude Academy, calls the missing piece Performance Description: specifying the collaborative behavior you want from Claude. The course suggests asking whether Claude should be concise or detailed, challenging or supportive, and focused on ideas or on analysis. The founder can answer each choice directly: "Be concise. Challenge my assumptions. Stick to analysis of what's here, and hold off on new ideas." For an early brainstorm she could make the opposite choices and ask for detailed, supportive, idea-focused responses.